**`claude_science_modal_enabled`**

`claude_science_modal_enabled` is an update type in the `updates` array of a Compliance API `ClaudeOrganizationSettingsUpdated` activity, returned by `GET /v1/compliance/activities`. It records that the organization changed the setting letting members connect Modal cloud compute in the standalone Claude Science desktop app. Both `current_value` and `previous_value` are boolean or null.

```json
{
  "type": "claude_science_modal_enabled",
  "current_value": false,
  "previous_value": true
}
```